Two Go microservices at a ski resort ask Claude to reason about avalanche-patrol schedules. One calls Claude Opus 5.6 and the other Claude Sonnet 4.6. The developer wants the smallest possible request struct and wonders whether the line that turns reasoning on can go.

Both services want adaptive thinking, where Claude determines when and how much to think. On models where thinking is always on or on by default, a Claude API request may omit the `thinking` field (`Thinking` in Go and C#). Leaving it out keeps thinking on for Claude 5 and later models and Claude Mythos Preview, so the Claude Opus 5.6 service can drop the line.

Claude Sonnet 4.6 differs, because omitting the field turns thinking off there. That service sets `Thinking` to `{type: "adaptive"}` and includes no `BudgetTokens` (the Go name for `budget_tokens`).